"If I set the model on the advisor tool, does that override the one on my request?" A Go developer trying Claude's beta advisor tool worried that one value would replace the other.

Neither overrides the other, because they name different roles. `Model` on `anthropic.BetaMessageNewParams` selects the executor, the request's top-level model. `Model` on `anthropic.BetaAdvisorTool20260301Param` selects the advisor.

```go
anthropic.BetaMessageNewParams{
    Model:     "claude-sonnet-5-6", // executor
    MaxTokens: 4096,
    Tools: []anthropic.BetaToolUnionParam{
        {OfAdvisorTool20260301: &anthropic.BetaAdvisorTool20260301Param{
            Model: "claude-opus-5-6", // advisor
        }},
    },
    Messages: []anthropic.BetaMessageParam{ /* ... */ },
    Betas:    []anthropic.AnthropicBeta{anthropic.AnthropicBetaAdvisorTool2026_03_01},
}
```

The two values are linked by one rule: the advisor must be >= the executor. The API answers an invalid pair with a 400.